The pair `updatedAgent, err` receives the two results of `client.Beta.Agents.Update`, the Anthropic Go SDK method (beta namespace) for changing a Claude Managed Agents agent. The error is handled first. Once it is known to be nil, the returned object is read, and its `Version` field gives the new version number. No separate lookup is required for that number. In the code below, `params` is an `anthropic.BetaAgentUpdateParams` value.

```go
updatedAgent, err := client.Beta.Agents.Update(ctx, agent.ID, params)
if err != nil {
    panic(err)
}
fmt.Printf("New version: %d\n", updatedAgent.Version)
```